**I've written plenty of MCP servers. Structurally, what do I have to add on the server side for something to count as an MCP App?**

Two things. An MCP App, meaning interactive UI that your server renders inside a Claude conversation, consists of a resource and a pointer to it. The resource has a URI in the `ui://` scheme, and its content is the HTML to render. The pointer is a `_meta.ui.resourceUri` field on the tool, set to that URI. In JavaScript, Claude's MCP Apps quickstart does it like this:

```js
const DICE_UI = 'ui://quickstart/dice';

// in the roll_dice tool's config:
_meta: { ui: { resourceUri: DICE_UI } },
```

The URI on the tool is the same one the resource is registered under, so a shared constant keeps them matched.